**Choosing model tiers by blast radius**

An error in a migration rulebook is copied into every translated file, so writing and amending it, a one-time job, calls for the largest model available. Implementers doing high-volume translation can run on a mid or small tier, with two reviewers and a compiler checking them. Fixers take the mid tier because the compiler does the real refereeing, and skeptic reviewers take the largest or mid tier according to gap complexity. Tokens are spent mostly in loops, and how far an error spreads matters more than a task's prestige. This is the model guidance in the CLAUDE.md of Anthropic's Claude Code Migration Kit.